After switching banks, a retired librarian wants her old bank gone from Claude before she adds the new one. It is the only bank she has connected, and she spent an afternoon setting up budgets.

Personal Finance, Claude's US-only beta for Pro, Max, and Ultra plans, removes a bank through unlinking. She opens her linked accounts (three-dot menu, then "Manage linked accounts," on the web and Claude Desktop; gear icon on iOS and Android), selects "Unlink" on the bank, and selects "Unlink" again to confirm. On iOS and Android, she taps the bank first to open it.

Order matters for her. Unlinking the last linked bank also resets the dashboard: widgets, their settings such as budgets, and setup answers are deleted, and this can't be undone. Linking the new bank first means the old one is no longer her last.